**Letting a Google Cloud VM read just a few secrets**

At a university lab, a research computing administrator runs Claude Code's self-hosted Agent Proxy on a Google Cloud VM. She wants it to fetch three tokens from Secret Manager and needs to know which account to authorize.

On a VM, the proxy reads Secret Manager as the attached service account, unless a credential file names another identity. She grants that identity the Secret Manager Secret Accessor role on those three secrets alone, and she gives the VM the `cloud-platform` scope.

Any process on the VM can use the same identity. For `gcp-secretmanager:` material, the secrets file setting that points an entry at Secret Manager, she therefore grants the identity nothing else.